With the `compact_20260112` edit (beta threshold compaction) attached, a Claude message thread behaves normally while input tokens are under the trigger. Upon reaching it, the API writes a summary and stops: `stop_reason` is `"compaction"`, and the response holds a `compaction` block, perhaps next to others such as server tool blocks. Inspect that block's `content` before using it, since `null` means no summary exists to start a new thread from. This applies on the Claude API, Claude Platform on AWS, and Claude in Microsoft Foundry.